**Whole client or one call? Scoping tracing settings in Ruby**

Some tracing choices describe everything a Claude API client does, such as the tracer provider it uses. Others describe a single request, such as the conversation it belongs to. The Anthropic Ruby SDK has a place for each scope. Client-wide OpenTelemetry settings go to the constructor, and per-call settings travel with the method call, for instance `client.messages.create`.

```ruby
# whole client
Anthropic::Client.new(open_telemetry: {tracer_provider: OpenTelemetry.tracer_provider})

# single call, as an argument of client.messages.create:
# request_options: {open_telemetry: {conversation_id: "conv_42"}}
```

The first form is the `open_telemetry:` argument, and the second is `request_options: {open_telemetry: {...}}`.